**Requesting a system prompt from an MCP client**

A server that wants the client's language model to run under particular system-level instructions can ask for them in Model Context Protocol (MCP) sampling, but it cannot count on getting them. The client is free to change or drop the requested text, and the server may never be told. The request goes in the optional `systemPrompt` field. Because protocol version `2026-07-28` deprecates sampling, existing implementations SHOULD migrate to integrating directly with LLM provider APIs.